**Q: Our HTTP client retries every 503 automatically. That should be fine for `registration_pending` on plugin creation, right?**

No, make an exception for it. When Create Plugin (`POST /v1/organizations/plugins`, in the Claude Plugins API for Claude Enterprise organizations) answers HTTP 503 with `error_code` `registration_pending`, the Plugin and its version have already been stored, and their IDs are in `details`. They are just not usable in claude.ai yet.

Sending the same create again would fail with `plugin_name_taken`, the 409 for a name already used in the marketplace, because the stored Plugin now holds that name. The correct follow-up is to create a version on the stored Plugin, which completes it.